`CMA_gate_human_in_the_loop.py` is the Claude Managed Agents notebook in Anthropic's claude-cookbooks repository that covers human-in-the-loop approval lanes with custom tools. It runs in about 3 minutes on the `gate/` fixture, which consists of a `policy.yaml` describing approval rules and twelve sample receipts. Between them, the receipts exercise every branch of the policy. Some are clean approves, some are clean rejects, and a couple are genuinely ambiguous cases that the notebook's agent should escalate rather than guess about.